During testing of a Windows customer-support video tool, a QA analyst noticed that after an agent left a call and came back, each notification appeared twice. A library update was also scheduled for the next deployment.

Both concerns appear under "Confirm Cleanup + Upgrade Posture" in the Zoom plugin's Video SDK Windows preflight runbook (anthropics/knowledge-work-plugins). For a Zoom Video SDK app on Windows, it says to leave or end the session and release helper/client resources. It says to remove listeners, with the stated purpose of avoiding duplicate callbacks on rejoin. It also says to re-check SDK version compatibility before deployment updates.

The doubled notifications match the duplicate-callback problem, so the analyst can ask whether the leave path removes its listeners. For the scheduled update, the team should re-check version compatibility before deploying.